**Retiring or changing a service account from TypeScript**

When an organization's service account is no longer wanted, the Anthropic TypeScript SDK provides archiving and has no delete call for it. Archiving posts to the account's /archive path, and its method is `client.organization.serviceAccounts.archive`. Modifying the account is a POST to the account's own path, done with `update` and a params object. Simply looking at it is a GET, done with `retrieve`. The service account ID comes first every time, and a `ServiceAccount` comes back every time.

```
// POST /v1/organizations/service_accounts/{service_account_id}/archive
client.organization.serviceAccounts.archive(serviceAccountID)

// POST /v1/organizations/service_accounts/{service_account_id}
client.organization.serviceAccounts.update(serviceAccountID, { ...params })

// GET /v1/organizations/service_accounts/{service_account_id}
client.organization.serviceAccounts.retrieve(serviceAccountID)
```